When a contributor pushes a new commit, a code-review bot's half-written comments on the previous one become useless. The bot currently waits for Claude's full reply and then throws it away. Its maintainer wants to receive the reply in pieces and quit as soon as the commit is outdated.

Setting `stream: true` on an awaited `client.messages.create()` call in the Anthropic TypeScript SDK delivers the response as Server-Sent Events (SSE). A `for await` loop consumes them, and every event has a `type`. There are two ways to cancel: `break` out of the loop, or call `stream.controller.abort()`.

```typescript
const client = new Anthropic();

const stream = await client.messages.create({
  max_tokens: 1024,
  messages: [{ role: "user", content: "Review this diff: ..." }],
  model: "claude-opus-5-6",
  stream: true
});
for await (const messageStreamEvent of stream) {
  console.log(messageStreamEvent.type);
  if (commitIsOutdated()) break; // the bot's own check
}
```

Code outside the loop, such as a handler for new commits, can call `stream.controller.abort()` instead.